A research librarian is writing a short guide for graduate students who want to look up public data on Claude usage. Before recommending a plugin for the job, he wants a full inventory of the tools it includes, with exact names.

The Anthropic Economic Index plugin, a read-only plugin in the Claude marketplace on claude.com, has nine tools. All of them share the prefix `econ_index_`:

```
econ_index_get_dataset_overview
econ_index_get_global_usage
econ_index_list_countries
econ_index_get_usage_by_country
econ_index_list_subregions
econ_index_get_usage_by_subregion
econ_index_get_occupation_usage
econ_index_list_top_work_tasks
econ_index_compare_regions
```

These tools query the Anthropic Economic Index, a public dataset tracking how Claude is used across countries, occupations, and tasks. His guide can group the nine by name: one for the dataset overview, one for global usage, two for countries, two for subregions, one for occupations, one for top work tasks, and one for comparing regions.